**My notes have the Go SDK at `github.com/anthropics/anthropic-sdk-go`. Use that for tracing?**

*I wrote that down some time ago. We have no OpenTelemetry in this repo.*

Your notes are missing a path segment. For OpenTelemetry tracing with the Anthropic Go SDK, the module path to install or upgrade includes `/v2`:

```bash
go get github.com/anthropics/anthropic-sdk-go/v2@latest
```

Since the repo has no OpenTelemetry SDK yet, you need a second command. It fetches the OpenTelemetry SDK and `stdouttrace`, the console exporter that prints spans (the records of each traced request or tool use):

```bash
go get go.opentelemetry.io/otel/sdk go.opentelemetry.io/otel/exporters/stdout/stdouttrace
```

A Go application that already uses the OpenTelemetry SDK runs only the first command.